# Will `/ultrareview` upload this checkout? A decision guide for Claude Code 2.1.285

Claude Code, Anthropic's agentic coding tool, has a review command called `/ultrareview` that uploads a local repository. Version 2.1.285 changed the upload rules on macOS and Linux. The questions below follow those rules.

**Which git version is installed?** The release made git 2.31 or newer a requirement for uploading a local repository.

**Was the checkout made with `--separate-git-dir`?** If so, `/ultrareview` refuses it. Earlier versions uploaded such checkouts with an older method.

**Is the current branch a symbolic ref?** A symbolic ref is a git reference that points to another reference. A checkout whose current branch is one gets refused, and the refusal comes with an explanation. Symbolic refs in general are left out of the upload.

**Is it a partial clone?** A partial clone is one made with git's `--filter` option, and the outcome depends on the git version:

- On git 2.31 or newer, the clone is sent as a working-tree snapshot. This replaced the earlier behavior of falling back or refusing when git's version looked too old.
- On older git versions, a partial clone that lacks some of its working tree's files is refused instead of fetched.
- A clone made without `--filter` uploads.

**Is the review a Code Review run on a pull request instead?** Version 2.1.285 also improved the check run that Code Review produces. It says when the repository's REVIEW.md wasn't applied, which can happen, for example, on a very large pull request or when REVIEW.md is a symbolic link.